**Treating plugins from one marketplace differently**

An administrator may want one plugin mandatory, another preinstalled, a third hidden, and the rest optional, all from the same catalog. Claude Desktop on 3P supports this starting with version 20.3155.0. The marketplace entry maps plugin names, spelled and capitalized as in `marketplace.json`, to levels:

```json
"installationPreference": "by_plugin",
"plugins": {
  "deploy-guard": "required",
  "expense-policy": "auto_install",
  "old-reports": "not_available",
  "*": "available"
}
```

The `plugins` map isn't valid with any other preference, so the entry must use `"by_plugin"`.